**Opening the export a connector produces**

Yusuf, a financial analyst, asks Claude to export a spreadsheet from the company's reporting server, and he wants both Claude and himself to open the result without fetching it separately.

In Claude Desktop on 3P (third-party), the key `mcpFileDownloadsEnabled` ("Allow file downloads from managed MCP servers") fits. It is a boolean available since version 19.28495.0. It saves the files that tools of managed MCP servers return so that Claude and the user can open them, and it covers the `http` entries of `managedMcpServers`.

```json
{
  "mcpFileDownloadsEnabled": true
}
```

Files come only from the server's host or from a host that sessions may reach, as listed in `allowedEgressHosts`. Yusuf's administrator should consider the risk first: Claude reads files that the server chose, and a hostile server can hide instructions inside them.